Listing only the extra file isn't enough when a self-hosted Claude Managed Agents stack runs from several Compose files. For an upgrade on Docker Compose, name every file, counting the base `docker-compose.yml` and a `docker-compose.override.yml` if you have one. A stack built from the base file plus `docker-compose.egress.yml` would use this:

```bash
export COMPOSE_FILE=docker-compose.yml:docker-compose.egress.yml
```

The colon-separated list goes in `COMPOSE_FILE`. A stack with its own project name needs that name exported too, as `COMPOSE_PROJECT_NAME`.